**Q: Could someone show me the smallest agent loop in Python with the Claude API? I learn best from code.**

Create a client, call `client.messages.create` inside `while True:` and branch three ways on the stop reason. You supply `tools` (your tool definitions), `messages` (starting with the user's task) and `run_tool` (your function that executes a tool).

```python
import anthropic

client = anthropic.Anthropic()

while True:
    response = client.messages.create(
        model="claude-sonnet-5",
        max_tokens=1024,
        tools=tools,
        messages=messages,
    )

    if response.stop_reason == "end_turn":
        for block in response.content:
            if block.type == "text":
                print(block.text)
        break

    elif response.stop_reason == "tool_use":
        tool_results = []
        for block in response.content:
            if block.type == "tool_use":
                result = run_tool(block.name, block.input)
                tool_results.append(
                    {
                        "type": "tool_result",
                        "tool_use_id": block.id,
                        "content": result,
                    }
                )
        messages.append({"role": "assistant", "content": response.content})
        messages.append({"role": "user", "content": tool_results})

    else:
        print(f"Stopped early: {response.stop_reason}")
        break
```

The last branch stops a cut-off reply from triggering the same paid request repeatedly.